# Questions admins ask about where Claude Tag shows up in Slack

**Does Claude join channels on its own initiative?**
Not outside three defined paths, each of which leaves a join with no inviter in Slack's audit log. A member can select **Add to channel** on a channel that Claude suggested in a direct message. A member can select **Approve and post** on a message that Claude drafted in a direct message for a public channel it hadn't joined. Or a public channel's name can match an auto-join channel pattern that an admin set.

**Where do the channel suggestions come from?**
When a member opens a direct message with Claude for the first time, Claude posts an introduction called the welcome message. A few public channels are suggested in it, and each comes with an **Add to channel** button that brings Claude into that channel.

**Once Claude is a member, does it always answer?**
No. It first checks the channel for guests and for sharing across workspaces. Those checks post similar-looking messages, mostly refusals plus one notice on a reply that Claude goes on to give. Match the precise text before adjusting settings, because causes and fixes differ by message.

**How is Claude kept out of a channel?**
Run `/remove @Claude` in it. Alternatively, switch off **Enable Claude Tag in this channel** for that scope in Claude Tag settings, which stops Claude from responding there even if someone adds it back.

**What if there are no per-channel switches?**
Where the **Slack** page in Claude Tag settings has one **Respond in channels** switch in their place, remove Claude and then add a blocked channel pattern for the channel's name.